Normal text needs a contrast ratio of 4.5:1 or higher and large text 3:1 or higher (1.4.3), while UI components and graphics need non-text contrast of at least 3:1 (1.4.11). Alongside these thresholds stand alt text for non-text content (1.1.1) and semantically conveyed info and structure (1.3.1). Together these four items form the Perceivable group in the WCAG 2.1 AA quick reference of accessibility-review, a skill of the Design plugin in Anthropic's knowledge-work-plugins repository.